**Production deployment of Claude Code self-hosted environments**

Deploying Claude Code self-hosted environments to production involves three areas for the runner fleet: hardening, egress, and git. The fleet is the set of runners on which the environment's sessions run. This work is distinct from taking the self-hosted Agent Proxy (public beta) to production, which deals with runner registration, paths around the proxy, git and GitHub limits, and Kubernetes. An organization that runs both the runners and the proxy has both sets of topics to consider.